Keeping one plugin's hooks alive in Claude Desktop on 3P while users' own hooks are off requires the Claude Code managed settings to install and turn on that plugin themselves. Store the plugin's files in the marketplace repository under a relative `source` path, then look up two values in `marketplace.json`: the marketplace's `name`, which goes where `acme-internal` appears, and the plugin's name, which goes where `prompt-guard` appears. The resulting `managed-settings.json` has this form:

```json
{
  "parentSettingsBehavior": "merge",
  "allowManagedHooksOnly": true,
  "extraKnownMarketplaces": {
    "acme-internal": {
      "source": { "source": "git", "url": "https://git.acme.example.com/claude-plugins.git" }
    }
  },
  "enabledPlugins": {
    "prompt-guard@acme-internal": true
  },
  "env": {
    "CLAUDE_CODE_SYNC_PLUGIN_INSTALL": "1"
  }
}
```